How much of a Claude API bill comes from generated text? A reviewer working from the application's code approaches the question by looking at how long typical visible replies run, whether a sentence or several pages, and by finding the place where requests are constructed to see one parameter's setting. That parameter is `max_tokens`, and reading it along with response length gives the cost profile its estimate of output spend.